The comps-analysis skill in anthropics/financial-services, Anthropic's GitHub repository for financial workflows, gives comparable company spreadsheets a restrained default palette of dark blue, light blue, light grey and white. Section headers get a dark blue background (`#1F4E79` or navy `#17365D`) with white bold text, shaded across the full row. Column headers get light blue (`#D9E1F2` or a similar pale blue) with centered black bold text. Data rows are white. Statistics rows get light grey (`#F2F2F2`) with black text and left-aligned labels. No other shading is added unless the user's template says otherwise.